A mid-conversation `role: "system"` message, an operator instruction placed inside `messages` in the Claude API, has placement rules on both sides. It must follow a `role: "user"` message, or an `assistant` message that ends in server-tool use. It must also be either the last entry in `messages` or be followed by an `assistant` turn. These rules apply on models that support the feature, such as Claude Opus 5.5.